**Verifying inline shell calls in a slash command**

When a Claude Code slash command embeds shell calls through the !` syntax, four questions need answers before it ships. Do the calls run properly? Is their output placed in the prompt? What happens when one fails? And, as a security matter, is execution limited to the commands that are allowed? The plugin-dev plugin's command-development skill puts these four checks in Level 6 of its testing-strategies reference, titled Bash Execution Testing.